An alert at a recipe-box company fires whenever the weekly menu-planning job logs a failure. For three weeks no menus arrived and no alert fired. It turned out that a teammate had deleted the agent behind the job.

The silence follows from how scheduled deployments in Claude Managed Agents (beta, header `managed-agents-2026-04-01`) treat a lost agent. A deployment starts sessions on a cron schedule and normally logs attempts as deployment runs. When its agent is deleted, the next scheduled trigger notices that the agent is missing and archives the deployment. When its agent is archived instead, that same operation archives the deployment. In both cases no deployment run is written, so an alert that watches for failed runs sees nothing.

Archiving is a lifecycle change that emits a **Deployment events** webhook event, so the alert should listen for that too. An archived deployment can't be modified.